Messaging between projects, a beta feature of Projects in the Claude apps announced on December 22, 2026, comes with a permission request. When one Claude project first messages another of the user's projects, the user is asked whether to permit it. The prompt offers two options, labeled "Allow once" and "Always allow".